Two tools, `search_jobs` and `get_job_details`, make up the tool list of a Claude marketplace plugin for finding hourly and part-time work. That plugin is Snagajob, listed at claude.com/marketplace/plugins/snagajob. With it added to Claude, a user can search for jobs near them and view job details inside the conversation.